After a call, a sales rep at a sign-printing shop typed "budget approved, wants it before the trade show" into a HubSpot note. The shop's owner wants to know whether that remark will lift the lead on the follow-up list.

It can. In the lead-triage skill of Anthropic's Small Business plugin, the urgency dimension runs from 0 to 25, and a lead gets +15 when a note contains "urgent," "ASAP," "deadline," or "budget approved". The condition is that the note bodies are actually fetched. The contact property `num_notes` only says that a note exists, so the count alone cannot fire the signal. The skill has Claude read `hs_note_body` for the top ~25 leads by provisional score, or for every lead with notes when fewer than 25 have them, and then re-score.